**Where do I tell a Claude Managed Agent about my MCP server: on the agent or on each session?**

Declare it on the agent. In the TypeScript SDK, the beta call `client.beta.agents.create` takes an `mcp_servers` array. An entry for a server reached by URL has `type: "url"`, a `name`, and the `url`:

```typescript
const agent = await client.beta.agents.create({
  name: "MCP Agent",
  model: "claude-opus-5-6",
  mcp_servers: [
    { type: "url", name: "my-tools", url: "https://my-mcp-server.example.com/sse" },
  ],
  tools: [{ type: "mcp_toolset", mcp_server_name: "my-tools" }],
});
```

The `name`, here `my-tools`, is the label that the `mcp_toolset` entry in `tools` refers to. Leave authentication out of the declaration: credentials are kept in a vault, which the session attaches through `vault_ids`.